An eval report for a Claude-based real estate listing writer looks thinner than expected. The developer suspects that some run files failed to load, so he searches the generated `state.json` and `report.html` for error messages and finds none.

In the hillclimb eval report tooling, those messages never reach the written files. The adapter, which reads the run directory, has three top-level diagnostic fields: `warnings` (`string[]`), `errors` (`string[]`) and `trace_stats` (`object[]`). Its `load()` function returns them in memory for `build-report.mjs` to print to stderr, under `--check` only. `build-report` strips all three before writing `state.json` or `report.html`, because they can carry absolute paths and filesystem error text.

To see what the adapter reported, the developer runs `build-report.mjs` with `--check` and reads stderr.